**How to set up a verifier agent for LLM-found vulnerabilities**

These steps follow Anthropic's guide "Using LLMs to secure source code" (May 27, 2026). A verifier agent checks whether findings reported by a discovery agent, the agent that searches code for vulnerabilities, are actually exploitable.

1. **Isolate it.** Start the verifier in a fresh container that shares neither a filesystem nor conversation history with the discovery agent. Exposure to the finder's reasoning may lead the verifier to agree instead of testing.

2. **Limit its inputs.** Supply only the proof of concept (PoC) or written finding, plus the codebase. Its job is to look for defenses the finder overlooked, for example upstream validation, auth gates, type constraints or unreachable code.

3. **Prompt it to disprove.** Tell the verifier to assume every finding is a false positive and to search for reasons it is wrong. Include clear criteria for what makes a true positive. The guide says this matters most when the discovery output has no PoC. The aim is to exclude as many non-exploitable findings as possible so that manual review takes less effort.

4. **Have it run a PoC where the sandbox allows.** If production can be sufficiently reproduced in a sandbox, prompt the verifier to build and execute a reproducible PoC. A working PoC lets you conclude the finding is exploitable. The inverse does not hold, since failing to produce a working PoC is not proof of a false positive.

5. **Add verifiers if needed.** When a single pass still lets too many unexploitable findings through, try several independent verifiers, which can consider different angles or run on different models, and take the majority vote. A separate judge that decides between the discovery and verification results is another option to consider.